**Sorting an agent's inputs in the launch-your-agent interview**

launch-your-agent is a Claude Code skill, published by Anthropic as a reference implementation in the GitHub repository anthropics/launch-your-agent, that interviews a technical founder and builds an agent on Claude Managed Agents (CMA). Its interview guide, `references/interview.md`, devotes Q3 to inputs: "What does it need to read or know to do this well?" Every input that the founder names is sorted into a CMA primitive, meaning a configurable building block of the agent. The guide calls this sorting the heart of the config.

Three kinds of input are the simplest. Documents, samples and exports that the founder already holds become Files attached to the session or deployment, or are pasted into the kickoff, the event that starts a run. Live public information, such as competitor sites and news, is covered by `web_search` and `web_fetch`, which the toolset already includes. The founder's code becomes a GitHub resource on the session or deployment.

Two kinds depend on a credential held in a Vault. A SaaS product behind a login that has a remote MCP (Model Context Protocol) server, such as Slack, Linear, Notion or GitHub, needs an `mcp_servers` entry, an `mcp_toolset`, and an `mcp_oauth` or `static_bearer` credential. An API or CLI keyed by an API key, such as Stripe, Airtable or the founder's own backend, uses an `environment_variable` credential with host allowlisting on that credential.

The remaining cases each have their own route. Internal-only services that the internet cannot reach map to an MCP tunnel, which is in research preview, so the skill has Claude flag it without promising it. Preferences, past decisions and other knowledge that should build up across runs go in a memory store. Inputs that need heavy parsing libraries, such as PDFs, spreadsheets or specific SDKs, call for the environment's `packages` (pip, npm, apt and so on).